**Paging through files by hand in the Anthropic TypeScript SDK's beta namespace**

Code that walked file pages manually, reading `has_more`, `first_id` and `last_id` and passing `before_id` or `after_id`, was affected by Anthropic TypeScript SDK 0.122.0 on 2026-08-27. Those fields belonged to `BetaFileMetadataPage`, a `Page<BetaFileMetadata>` that the release replaced. Pages afterward held `data` and `next_page`, and `FileListParams` paginated with `page` and `ids`. Loops that used `for await` auto-pagination kept working as before. The new page type, returned by `client.beta.files.list()`, was `BetaFileMetadataPageCursor`, a `PageCursor<BetaFileMetadata>`.